An organization that has never attached its own encryption key is not shut out of receiving records of human access by Anthropic personnel. Eligibility is a question for its contract terms or its Anthropic account representative, and a key is not required. A link does exist in the other direction, since attaching a key under customer-managed encryption keys (CMEK) can switch the records on. Those records, delivered through the Compliance API Activity Feed, are what Access Transparency provides.